Step 2 of the Zoom Phone preflight runbook in the partner-built Zoom plugin for Claude is titled "Confirm App and OAuth." It says the app type should be a General OAuth app for user/admin flows. The redirect URI and allow list should be exact and current, and the Phone scopes that the integration requires should be added. After any change to scopes, the runbook expects the app to be installed or re-authorized.